The design-critique skill in Anthropic's Design plugin (anthropics/knowledge-work-plugins) uses two tables in its output template. Usability findings go in one with the columns Finding, Severity and Recommendation:

```markdown
| Finding | Severity | Recommendation |
|---|---|---|
| [Issue] | 🔴 Critical / 🟡 Moderate / 🟢 Minor | [Fix] |
```

Severity has three levels: Critical (red), Moderate (yellow) and Minor (green). Consistency issues go in a separate table whose columns are Element, Issue and Recommendation.